**Asking Claude Code for web data in plain language**

To fetch a webpage as clean text, a Claude Code user asks the agent to scrape its URL "as markdown". For structured search results, the prompt starts with "Search Google for" and continues with the query. Structured data from a supported platform comes from a request such as "Get the product details from this Amazon URL". All three kinds of natural-language prompt are ways of using the Bright Data plugin from the Claude marketplace.